The maker of an essay-feedback app is upgrading from Claude Sonnet 5 to Claude Sonnet 5.5. Months ago he tuned how hard the model works, and his plan is to change only the model name and keep everything else.

That tuned value is the effort level, `output_config.effort` in the Messages API, which controls how many tokens Claude spends. Claude Sonnet 5.5 accepts all five levels (`low`, `medium`, `high`, `xhigh` and `max`) and uses `high` by default on the Claude API. The names match, but the calibration differs: a given level doesn't yield the amount of thinking that it did on Claude Sonnet 5.

He should run a fresh effort sweep, meaning his evals repeated at different levels, and choose from the results. In the Python SDK, each run sets `model="claude-sonnet-5-5"` and a value such as `output_config={"effort": "medium"}`.